**Output token usage that exceeds the requested limit**

A Claude API response can report more output tokens than the request appeared to allow. This can happen with server tools, because one request may then involve several calls to the model, pushing `usage.output_tokens` above the limit. The limit in question is `max_tokens`. It counts Claude's thinking tokens and its text tokens as a single total, and Claude stops writing at that point. It applies request by request, so each request in a tool loop is bounded separately.